The text of a reply from Claude Opus 4.6 sits at `message.content.first.text` when Ruby code calls the model on Amazon Bedrock (`bedrock-runtime`). That `message` comes back from `messages.create`, called on the Bedrock client class of the Anthropic Ruby SDK, `Anthropic::BedrockClient`. One caution applies to this model: the latest SDK sends API version `2026-10-21` by default, which can produce a 400 error, so install the last major version that precedes it.

```ruby
require "anthropic"

client = Anthropic::BedrockClient.new

message = client.messages.create(
  model: "global.anthropic.claude-opus-4-6-v1",
  max_tokens: 256,
  messages: [{role: "user", content: "Define photosynthesis in one line."}]
)

puts message.content.first.text
```